The maintenance export of Anthropic's Claude for Manufacturing plugin covers a rolling 90 days, measured on the `opened_at` field. Because of that window, a work order that is reopened or closed late shows up in the next export. Late or corrected records are re-exported in full inside the window, and when the same `work_order_id` appears in more than one file, the newest file wins.